An eighth-grade teacher has already chosen an annotation frame for a primary source task and is tempted to add a second aid that walks students through the same points again. The social studies reference of Anthropic's `k12-lesson-differentiation` skill tells Claude how to handle this decision when it builds tiered worksheets. Claude picks a primary scaffold first. It adds a second only if that one contributes a genuinely different mode, and if the second asks the student to do the same cognitive work, Claude drops it. Her proposed aid repeats what the frame already asks, so it would be left off. The rule sits alongside a density cap of 1–2 embedded scaffolds per task, where embedded means printed directly on the task.